**`anthropic.tool_result.content`**

`anthropic.tool_result.content` is a Content attribute on OpenTelemetry tool spans from the Claude API and the Anthropic SDK. Its value is a JSON string with an array of content blocks: the `content` of the tool result that goes back to the model. Error results are included too, except on Managed Agents when the connection to the MCP server failed. If `content` is a string, it becomes an array with one `text` block. On API spans for the Messages API, a server tool result whose `content` is one object, such as a `code_execution_result`, becomes an array holding that object.